**Zero-input sign-on to an LLM gateway from the Claude Office add-in**

An organization whose LLM gateway already validates Microsoft Entra JWTs (audience `aud` and scope `scp`, checked against its own API resource) can let users open the Claude Office add-in and chat without entering anything. No separate `gateway_token` has to be issued, and no hop through a bootstrap endpoint is required. Each gateway request carries the user's Entra access token in an `Authorization: Bearer` header, and the add-in renews the token silently ahead of expiry. The manifest setting that enables this is `gateway_auth_source=entra`, passed to the `build-manifest.mjs` script of the `claude-for-msft-365-install` plugin.